**Q: I handle exemption certificates at my company and a colleague said Claude's Anrok plugin can archive them and even create requests for them, not just list them. Is that right?**

Your colleague is right about the tools. The Anrok plugin in the Claude marketplace has five certificate tools. Two are for reading, get_certificate and list_certificates. The other three are create_certificate, create_certificate_request and archive_certificate, so archiving and certificate requests each have a tool of their own. The plugin's description counts exemption certificates among the Anrok data that Claude can read and gives uploading a certificate as one of the actions it can take.